A retail holding company manages several brands, each a child organization under one parent. Its central team tries to fetch everyone's signed access history in one call with the parent's key and gets a `400`.

Each request to the Access Transparency transparency log (beta, Compliance API) reads exactly one organization's log. A parent-organization-level key must name one child in the `organization_id` query parameter on every request, so the team loops over its enrolled children:

```bash
curl --fail-with-body -sS \
  "https://api.anthropic.com/v1/compliance/transparency_log/checkpoint?organization_id=$CHILD_ORG_ID" \
  -H "x-api-key: $ANTHROPIC_COMPLIANCE_ACCESS_KEY" \
  -H "anthropic-version: 2026-10-21"
```

The value can be the `org_...` tagged ID or the organization UUID. A brand using its own organization-level key reads its own log and may leave the parameter out. If it does send `organization_id`, the value must name the key's own organization.